The hackathon is over, and Kofi is writing a cleanup script to retire the temporary team areas he set up in his company's Anthropic organization. He types `.delete` out of habit, and his editor offers no such completion.

The editor is right. In the Anthropic Python SDK, the beta resource `client.beta.organization.workspaces` has an archive method but no delete method, so archiving is the call for a workspace he is finished with.

```python
for workspace_id in hackathon_workspace_ids:
    client.beta.organization.workspaces.archive(workspace_id)
```

`archive(workspace_id)` takes the workspace ID as its only argument. It sends POST /v1/organizations/workspaces/{workspace_id}/archive, which is a POST to an `/archive` subpath and not a DELETE request. The return value is a `BetaWorkspace`, the same type that `create`, `retrieve` and `update` give back.